"400" is the only thing an escape-room booking company's script prints after asking Anthropic to look over a new Google Cloud Storage bucket. The engineer begins guessing which permission is wrong.

Guessing is unnecessary, because the response names the problems. The call is the Admin API's activate request for an External Storage, Anthropic's record of a bucket used for customer-owned storage in Enterprise Frontier Safeguards (beta) on Claude Platform. When a check fails, the 400 error has `error.details.error_code` set to `storage_verification_failed`, and each item in `error.details.failed_checks` carries a `message` saying what to do.

The engineer should print those messages, act on each one, and send the activate request again. A fix that involved applying the Terraform file again calls for a 10-minute wait first. If a `message` says to create new External Storage, the new one is what gets activated.